A technical writer at a small hardware firm has inherited a folder of old guides saved in formats other than markdown, and she has been asked to turn them into pages on the company's documentation site, which is built with Mintlify. Reworking each file by hand is the part she wants help with.

The Mintlify plugin, listed in the Claude plugin marketplace on claude.com, is meant for building documentation sites with Mintlify. Its listing names three jobs. It converts non-markdown files into properly formatted MDX pages, MDX being the format of the pages that the plugin creates and edits. It adds and modifies content with correct component use. It also automates documentation updates. For the writer's folder, the first job is the relevant one: with the plugin installed, she asks Claude to convert the old guides into MDX pages.